Looking for the Claude Managed Agents methods on an Anthropic Go SDK client means going one level down. A call that creates an environment reads `client.Beta.Environments.New` and takes `anthropic.BetaEnvironmentNewParams`, while agent operations hang off `client.Beta.Agents`. The type that names a session's agent is `anthropic.BetaSessionNewParamsAgentUnion`. One word recurs in all of them, as the namespace on the client and as the prefix on the parameter types: `Beta`.

```go
client := anthropic.NewClient()
agentRef := anthropic.BetaSessionNewParamsAgentUnion{
    OfString: anthropic.String(agent.ID),
}
```